**My data controls response says CMEK is enabled, so I figured every region has a key. But some regions are missing. Is that a bug?**

That is expected. In Google-managed project data controls (Claude API beta, for Claude on Google Cloud's Agent Platform), the customer-managed encryption key control `cmek` has type `enabled` when at least one region has a key. Type `disabled` means it is off and holds no keys.

An enabled control has two maps keyed by region code. `external_key_ids` gives the External Key ID (`ekey_...`) configured for each region and omits any region without a key. `status` gives each region's status, and a region that your organization is not offered may have no entry. Anthropic may also add regions.